# Help desk questions about Claude Desktop v18.19841.1

**Why does my version number suddenly start with 18?**
The release of 2026-12-01 changed how Claude Desktop versions are numbered, moving the first number to 18. Version 18.19841.1 came with Claude Code 2.1.334, while 18.19841.0, which reached some computers earlier, came with 2.1.332. Anyone arriving from 6.28899.6 or an older version also got the changes from 7.37095.0.

**Windows shows a warning about policy that isn't applied. What does it mean?**
That warning was added in this release. It appears when machine policy in `HKLM` keeps per-user policy in `HKCU` from applying. Look in the log or the diagnostic report for the names of the affected settings. To make one apply, set it in `HKLM` and restart Claude.

**A command from a marketplace plugin disappeared. Who can restore it?**
If the plugin lacks its own `plugin.json` and the marketplace's entry defines the command by name, the command can be missing after this release. Whoever ships the plugin can keep the command by including it as a file in the plugin's `commands` folder.

**I deleted a local Code session. Can I still resume it in a terminal?**
You may not be able to. The release applied this even to conversations that you continued in a terminal, or opened in the app by resuming or importing. Delete can also offer to remove the session's closed side chats.

**Our organization turned off saved SSH passwords, so why does the connection dialog say Password saved?**
The SSH connection dialog began showing Password saved and Forget whenever a password is saved for the connection, including one kept from before the organization's change. Select Forget to delete it.